A fitness app used to compel Claude Fable 5 to call a workout-logging function, and it used the same trick on a fake function purely to get well-formed data back. Claude Fable 5.2 returns a 400 error for that kind of forced `tool_choice`, so both uses need replacements.

For the real function, leave `tool_choice` at `auto`, name the tool in the instruction, and set `strict: true` on the tool. That setting is strict tool use, which makes the call match the tool's schema. For the fake function, drop the tool and use JSON outputs, which fit the case where a tool was forced only to get schema-valid JSON. Both features belong to structured outputs, which aren't available for Claude Fable 5.2 in an organization with customer-managed encryption keys. There, keep `auto` and the instruction, leave out `strict`, and validate the tool input in code.